# Worked example: one shared task, two audiences

In Anthropic's `k12-lesson-differentiation` skill, the file `differentiation.json` describes a teacher plan and three student worksheets. Content used by more than one of them is registered a single time in the file's `shared` block and brought into each document with a `from_shared` block, which keeps the plan and the tiers from drifting apart.

A `shared` value can be a string, a block, an array of blocks, or a faceted object. The faceted object holds a `teacher` version, a `student` version (which may be null) and optional `stimulus` blocks. Here is an illustrative task registered as `t1` inside `shared`:

```json
"t1": {
  "teacher": "Read the task aloud and give students time to mark the line.",
  "student": "Mark where one half belongs on the line.",
  "stimulus": [{"type": "number_line", "min": 0, "max": 1, "ticks": 0}]
}
```

Each document includes it with the same kind of reference:

```json
{"type": "from_shared", "key": "t1"}
```

**On a student page**, the `student` facet renders first: "Mark where one half belongs on the line." The `stimulus` number line follows it.

**On the teacher page**, the order differs. The number line comes first, then the teacher facet as plain script, and last the student facet as a single "Students see" line.

The name `t1` has no effect on any of this, because key names carry no special rendering. A key for vocabulary or misconceptions shows whatever blocks were composed for it. Only `standard` is special: it assembles `standard_code` and `standard_text`.